A team that wants evidence enforced and its own prompt judging the work writes the loop itself, in one of three ways. Agent SDK code makes separate generator and evaluator `query()` calls, following the `evaluator_optimizer` notebook. A headless setup built on `claude -p` places `claude --agent evaluator -p` between builds in a wrapper script. Inside Claude Code, a custom Stop hook starts the evaluator as a fresh `claude` process after every turn and blocks unless it returns `PASS`. These are the routes anthropics/cwc-long-running-agents gives for gating with the default-FAIL contract (`test-results.json` and `verify-gate`) and a custom `evaluator.md`.